**Stdio and HTTP servers compared: implementation rules for MCP TypeScript SDK v2**

A server built on v2 of the Model Context Protocol (MCP) TypeScript SDK can run over stdio or over Streamable HTTP. The quality checklist in the mcp-builder skill's Node/TypeScript v2 guide (anthropics/skills repository) has one transport-specific item for each.

| | stdio server | HTTP server |
|---|---|---|
| How it is served | `serveStdio(createServer)` | `createMcpHandler(createServer)` + `createMcpExpressApp()` + `toNodeHandler()` |
| Checklist rule | Nothing writes to stdout, which carries the protocol | Host/Origin validation stays in place, and bearer auth is added when the server is exposed beyond localhost |

The other implementation items are stated without regard to transport.

Both serving styles take a factory function, `createServer()`. It should build and return a new `McpServer` each time it is called, with everything registered inside the function. Shared clients are kept outside it, at module scope.

Requests that the server makes to upstream services should pass along `ctx.mcpReq.signal`, the v2 replacement for v1's `extra.signal`, and should also have a timeout. The code is written in strict TypeScript without `any`, and data from upstream is validated wherever it feeds `structuredContent`.

Packaging and verification are also common ground. The project's `bin` points at `dist/index.js`, and `src/index.ts` opens with `#!/usr/bin/env node`. A server counts as verified when `npm run build` finishes with no errors and the self-check script, which calls the tools as a client would, passes against the built server.